**Who reads Claude Fable and Claude Mythos thinking blocks**

Claude Fable 5.2 and Claude Mythos 5.2 produce thinking blocks that three models with preserved thinking can read: Fable 5.2, Mythos 5.2, and Claude Opus 5.6. Preserved thinking is the Claude Platform feature that decides which earlier reasoning a model can use. Blocks from Claude Fable 5.1, Claude Mythos 5.1, Claude Fable 5, and Claude Mythos 5 have a different audience. Among models with preserved thinking, only Fable 5.2, Mythos 5.2, Fable 5.1, and Mythos 5.1 read them.